**We're on a Team plan. Claude's verification-code lookup works in the cloud browser for us too, right?**

No, because Team plans don't include the cloud browser, and neither do Enterprise plans. According to Anthropic's December 18, 2026 changelog, Claude can find two-step verification codes during a task in three places: the built-in browser in Claude Cowork, Claude in Chrome, and the cloud browser. For a Team plan, that leaves the built-in browser in Claude Cowork and Claude in Chrome. In those browsers, when a site asks for a code mid-task, Claude can find it in a connected app such as your email and fill it in after you give your OK.